**I'm new to Claude Code, and signing in with my Claude account asked for access to my claude.ai plugins. A coworker who set up a while back doesn't remember that. Is it expected?**

Yes, that request is part of the normal sign-in. Claude Code 2.1.273 (September 15, 2026) changed sign-in with a Claude account so that it also requested access to your claude.ai plugins, in addition to what it had asked for before. If your coworker signed in on an earlier version, the plugin request wasn't yet part of the flow, which would explain the difference.

The change was specific to signing in with a Claude account. Each of you can run `claude --version` to compare installed versions.